**No-verdict denials in Claude Code auto mode**

Sometimes auto mode blocks a tool call without the classifier having judged it: either its response was unparseable, or a separate safety check turned down the classifier's request. Claude Code handles the follow-up itself, stating in the rejection message whether the model should try later or proceed to something else. The `PermissionDenied` hook still runs for these denials and can log them, but the retry signal it would otherwise send, `"retry": true` in `hookSpecificOutput`, has no effect.